**Drawing the family tree of delegated work**

Amara leads a research tooling group whose Claude Code sessions hand tasks to helper agents, some of which spawn further helpers. She wants a diagram of who started whom and which helper made each model request.

Claude Code tracing (beta) puts two identifiers on the `claude_code.llm_request` span, the record of one API request. `agent_id` identifies the subagent or teammate that issued the request. `parent_agent_id` identifies the agent that spawned it.

Missing values have meaning here. A request from the main session has neither attribute. An agent spawned directly from the main session has an `agent_id` but no `parent_agent_id`. An agent spawned by another agent has both. Amara links each `parent_agent_id` to the matching `agent_id` and places agents without a parent directly under the main session.